The county court where a housing clinic files most of its cases has a standing order that differs from statewide practice, and the supervising attorney wants AI-assisted drafts and deadlines to account for it. In Anthropic's legal-clinic plugin, she records this in Part 2 of `/legal-clinic:cold-start-interview`, the one-time setup. The part takes 1-2 minutes and asks for three things: the state, the primary county or district court(s) where cases most often land, and any local rules or standing orders that diverge from state defaults. The standing order belongs in the third answer.

These answers feed `/draft`, `/research-start`, `/memo` and `/deadlines`, because jurisdiction determines filing formats, research scope and default deadline calculations. The state drives everything jurisdiction-aware, including eviction timelines, protective order procedures and filing formats.